**Q: I own an organization in Claude for Government and can see Compliance API on my Config page, but it won't let me edit it. Did someone lock it?**

No lock is needed for that one. **Compliance API** is a setting that only a tenant administrator can set, and so is **Let organizations manage their own seat tiers**. Both are listed on the tenant Config page and on the organization Config page, but at the organization level they are always read-only. To get either changed, ask a tenant administrator. These are exceptions: almost all Config settings in Claude for Government can be set at either the tenant or the organization level. Tenant-only settings also can't be set for a directory group.